`/client-comms-log` is a skill in the legal-clinic plugin, titled Claude for Law School Clinics, which Anthropic publishes in its GitHub repository anthropics/claude-for-legal. The skill records a clinic's communications with a client: calls, emails, texts, letters, in-person meetings and voicemails. Each case has its own record, and that record is append-only, meaning entries are added to it but not rewritten. Every entry is dated and gives the direction of the contact, the medium, a summary and any action items.